Ten folders of notes sit beside a language-learning app's agent: vocabulary gaps, pronunciation habits, lesson history and more. The developer copies them by hand onto the server where the agent's tools run and wants something sturdier.

Memory stores in Claude Managed Agents keep such files across sessions. A session on a self-hosted environment attaches them exactly as a cloud session does, through `resources` at session create. The limit is 8 stores per session, so ten folders need merging or selecting.

```python
resources=[
    {"type": "memory_store", "memory_store_id": vocabulary_store_id, "access": "read_only"},
]
```

On self-hosted, a Python, TypeScript or Go SDK worker is required, because that worker downloads and syncs the stores. This is not available on Claude Platform on AWS or Claude Models on Google Cloud (Anthropic managed).